Binti, a child welfare technology company, required an AI partner that offered HIPAA compliance, SOC 2 certification and guarantees against training on client data. It evaluated multiple AI models using mock family interviews and chose Claude because, according to Anthropic's customer case study, it excelled at both security and appropriate boundaries. Binti co-founder and CEO Felicia Curcuru said: "Anthropic prioritizes security and trust above everything else. They don't train on our data and made HIPAA compliance straightforward."